To log or display which model finished a streamed answer after a mid-stream fallback, don't rely on the event that opened the stream. In the Claude API's server-side fallback beta, a refusal can move the request to another model after `message_start` has reported the one originally requested. The correct value sits in the `fallback` blocks: find the last one and read its `to.model`.